The launcher script set in `CLAUDE_CODE_PROCESS_WRAPPER` (Claude Code v2.1.208 or later, ignored on Windows) must call `exec` from the directory it started in. Claude Code works in the directory it starts in, so a launcher that changes directory can start a session in the wrong project. Namespaces and sandboxes need extra care. If entering one resets the working directory, change back to the starting directory inside it before the `exec`. If it resets the environment, re-export the inherited environment inside it verbatim.